Calls under `client.beta.memory_stores` in the Anthropic SDK carry the beta header `agent-memory-2026-07-22` automatically. This header enables Memory Stores, part of the Claude Managed Agents beta, and on those endpoints it replaces the general header `managed-agents-2026-04-01`. The developer has nothing to add, and should in particular avoid adding `managed-agents-2026-04-01` to such a call, because a memory store request with both headers returns a 400.